`onCloudRecordingStatus(RecordingStatus status)` and `onCustomizedLocalRecordingSourceNotification(ICustomizedLocalRecordingLayoutHelper* layout_helper)` are two handlers of the `MeetingRecordingCtrlEventListener` template in the Zoom plugin's Windows Meeting SDK reference, from Anthropic's knowledge-work-plugins repository. The first receives the status of cloud recording and prints it. The second concerns customized local recording sources, and in the template it only logs that the notification arrived, without using its pointer argument.

```cpp
void MeetingRecordingCtrlEventListener::onCloudRecordingStatus(RecordingStatus status) {
    std::cout << "Cloud recording status: " << status << std::endl;
}
```